**`SSE connect failed (HTTP` and other connect failures**

`SSE connect failed (HTTP` followed by a status code, in a Claude Code self-hosted runner's log, directs you to the proxy's own log. If the proxy answered the session's event stream request itself, let the request through it. When `SSE connect failed (` is followed by text other than a status code or `no response in 30s`, that text is the error, and you should find the same connection in the proxy's log. This holds for v2.1.287 or later at the default `--log-level info`. Self-hosted environments are in public beta on Team and Enterprise plans.